**Confirming before a repository is changed**

Version 2.1.327 of Claude Code added a confirmation step ahead of any repository change made by its GitHub app install command. That release also reworked the steps for the repository, the secret and the API key: errors are clearer, messages are shorter, a spinner appears, and the standard list and keys are used. All of this belongs to one command:

```
/install-github-app
```